# Two ceilings on an MCP tunnel: certificates and routes

An MCP tunnel in Claude Enterprise holds at most two certificate authorities (CAs), and it has a route limit. These notes cover research preview tunnels only on release 3.0.0 or later. An Owner is a claude.ai user with the Owner or Primary Owner role.

**The certificate ceiling.** The setup component logs `maximum of 2 non-archived certificates` when there is no room for a new CA. Recovery has three steps:

1. Together with an Owner, revoke a certificate that nothing uses.
2. Run setup again. If the failed install was removed, add the cluster or host again instead.
3. Test the tunnel with a tool call.

The choice of certificate matters. An install that still uses a revoked CA fails its requests immediately, until an Owner adds the CA again or you replace it.

The same ceiling sets the order of work after `the CA that you supply is not usable`. The rest of that message names a requirement to meet. When meeting it takes a new CA and no install uses the refused one, an Owner revokes the refused CA before the new one is added.

If the CA can't issue a server certificate for its full 90 days, replace your own CA, and revoke nothing when it's the CA in use. In every other case, add the new CA to the tunnel before supplying it. A first install repeats the **Your own CA** step of the Helm or Docker Compose certificate setup with the new CA.

**The route ceiling.** The tunnel client logs `exceeds limit 100` when the tunnel is over its route limit. Remove routes, move some to another tunnel, or ask your Anthropic account team about the limit.